**Where did Anthropic get the test cases for its code reviewer?**

From its own history of mistakes. The authors of "The path to an AI-native SDLC: where and how to start" (Louis Claxton, Reshmi Krishna and Bernard Park, December 17, 2026) say Anthropic built its reviewer's eval set, a collection of test cases that define correct results, from past pull requests (PRs) that caused incidents. The reverts and fix-forwards for those PRs were included as well. Engineers who knew the code then confirmed each bug. The authors offer this as an example for teams looking for evals in their own repositories.